`stop_reason` is the field of a Claude Messages API response that gives the reason the response stopped. It has eight possible values:

- `"end_turn"`
- `"max_tokens"`
- `"stop_sequence"`
- `"tool_use"`
- `"pause_turn"`
- `"refusal"`
- `"model_context_window_exceeded"`
- `"schema_enforcement_failed"`

The field's type also allows null, but that value occurs only in the `message_start` event of a streaming response.